**Reaching the 50% weekly share on Max or Ultra**

A Max or Ultra subscriber who hits the 50% mark has two ways forward: pick a different model, or keep going on usage credits when credits are enabled. The 50% figure is a ceiling within the weekly usage limit and not an extra allowance, since the same usage is also deducted from the regular limits. Two model families draw on this single pool, so Claude Fable use reduces what remains for Claude Mythos and the reverse.